The marketing-campaigns skill of the merchant agent in anthropics/commerce-agents shapes how a campaign review is presented. Claude is told to report acquisition and retention campaigns side by side, each with the measurable it is judged on, rather than ranking them on one number. The review's figures are shown with `present_metrics`. A send that `get_campaign_performance` did not return is reported as not visible to this flow.